**Q: I assumed that connecting Vanguard Advisor Tools would let Claude pull up my clients' Vanguard accounts. Doesn't it?**

No. The Claude marketplace listing for Vanguard Advisor Tools states that the connector does not access, return or store any client information, account information or personally identifiable information (PII). Client accounts are therefore outside what it can bring into Claude.

Under the heading "Data Scope," the listing sets two further limits. The connector is read-only, and it exposes only publicly available US model data. What it does supply is Vanguard's model portfolio data, such as expense ratios, asset class, start date and portfolio characteristics, which advisors can use to research and compare solutions.